No workloads run in the parent organization of a Claude Enterprise tenant, and it has neither Claude API keys nor Admin API keys. It is absent from Claude Console at `platform.claude.com` altogether. An owner who needs a key for the Compliance API should work in claude.ai instead of Claude Console. The **API** page under **Organization settings** in claude.ai is where a Compliance Access Key gets created.